Which workspace should a Claude API request run in when its Developer API key is scoped to the whole organization? The request has to say so itself, by sending a workspace ID that looks like `wrkspc_01AbCdEfGhJkLmNpQrStUvWx`. Moving from raw HTTP to a client SDK doesn't remove the step, because the developer still passes the value personally.

```http
anthropic-workspace-id: wrkspc_01AbCdEfGhJkLmNpQrStUvWx
```

The header that carries the ID is `anthropic-workspace-id`.